When the code-modernization plugin for Claude Code flags a rule in a legacy system, the call on that rule belongs to a person. The person's verdict is stored rule by rule, and three later parts of the work read it: the plan, the build and the tests. The command that captures these verdicts in version 1.0.0 is `modernize-review`.